**Quick sanity check: with the text editor tool on the Claude API, Anthropic's servers apply the edit for me, correct?**

They don't. The text editor tool is client-side and runs in your environment, so Claude only asks for a change and your application makes it. An edit request arrives as a Messages API response with `stop_reason: "tool_use"` and a `tool_use` block named `str_replace_based_edit_tool`. Here is the block `claude-opus-5-6` returns in Anthropic's worked example to add a missing colon:

```json
{
  "type": "tool_use",
  "id": "toolu_01PqRsTuVwXyZAbCdEfGh",
  "name": "str_replace_based_edit_tool",
  "input": {
    "command": "str_replace",
    "path": "primes.py",
    "old_str": "    for num in range(2, limit + 1)",
    "new_str": "    for num in range(2, limit + 1):"
  }
}
```

At this point `primes.py` is unchanged. Your code opens the file, swaps `old_str` for `new_str`, and reports the outcome back to Claude.